Access Transparency records each time someone at Anthropic views your data. With Enterprise Frontier Safeguards (EFS) or Enterprise Data Controls (beta on Claude Platform), it turns on one workspace at a time on Claude Platform and on Claude Models on Google Cloud (Anthropic managed). Three actions trigger it for a workspace: turning on EFS, attaching a customer-managed key, or turning off Anthropic Human Review, the review of automated safety monitoring findings by a small Anthropic team.